Reviewing requests for a higher spend limit in the Claude API's beta Spend Limits API involves two read operations. One shows the increase requests in order from newest to oldest, and it is called List Spend Limit Increase Requests. The other fetches one request by its ID and is called Get Spend Limit Increase Request. Both use `GET` under `/v1/organizations/spend_limit_increase_requests`.

```
# list, most recent first
GET /v1/organizations/spend_limit_increase_requests

# retrieve one
GET /v1/organizations/spend_limit_increase_requests/{spend_limit_increase_request_id}
```